**Fast mode on the Claude API**

Fast mode is set with the `speed` field on a Claude API request. It runs the same model with faster output at a higher price, so the speed is paid for in dollars rather than capability. That places it first among the latency tradeoffs, a group that also includes effort level, model choice and turning thinking off.